The plan-zoom-integration skill, part of the partner-built Zoom plugin in Anthropic's knowledge-work-plugins repository, tells Claude to raise the hard risks of a Zoom integration early in planning. It names five candidates in step five of its workflow: "Call out hard risks early: OAuth setup, webhook verification, SDK environment limits, marketplace review, or MCP client constraints."